A freight-tracking company labels all outgoing HTTP traffic with a custom header. Its Go service summarizes delivery notes with Claude, and nearly every request should carry the same label, but the nightly report job needs a different one. The developer wonders whether that job requires a second client.

One client is enough. In the Anthropic Go SDK, `option.WithHeader` given to `anthropic.NewClient` attaches the header to everything the client sends. Repeating the option with the same header name on a single call replaces the client's value for that call.

```go
client := anthropic.NewClient(
	option.WithHeader("X-Some-Header", "custom_header_info"),
)

// Nightly report job
message, err := client.Messages.New(ctx, params,
	option.WithHeader("X-Some-Header", "some_other_custom_header_info"),
)
```

`params` holds the job's `anthropic.MessageNewParams`. The report request goes out with `some_other_custom_header_info`, and the other calls keep `custom_header_info`.